**Quick Python script to print each Claude Enterprise member's spend against their limit?**

*First time touching the admin side, so a working snippet would help a lot.*

The Anthropic Python SDK exposes the Spend Limits API under `client.beta.organization.spend_limits`. Put an Enterprise Admin API key with the `read:spend_limits` scope in `ANTHROPIC_API_KEY`, then iterate over the effective limits, meaning the limits resolved for each member:

```python
import anthropic

client = anthropic.Anthropic()

effective_limits = client.beta.organization.spend_limits.effective.list(limit=20)

for effective_limit in effective_limits:
    scope = effective_limit.scope
    if scope.type == "user":
        amount = effective_limit.amount or "unlimited"
        print(f"{scope.user_id}: {effective_limit.period_to_date_spend} of {amount}")
```

The `scope.type` check guards access to `scope.user_id`. A null `amount` means unlimited, hence the fallback text. The SDK fetches more pages as you loop, so `limit=20` is the page size. Printed amounts are minor units, cents for USD.